`AnthropicGoogleCloud` is a client class in the Anthropic Python SDK. It reaches the offering called "Claude Models on Google Cloud (Anthropic managed)" and exposes the full Anthropic API through Google Cloud: Messages, Models, Batches, Files, Admin, and every beta surface. Two things run on the Google side. Requests are authenticated with Google Cloud IAM credentials, and billing flows through Google Cloud Marketplace. The class is imported from the top-level `anthropic` package:

```python
from anthropic import AnthropicGoogleCloud
```